**Letting Claude reach a server on your own machine**

Lucía, a data analyst who writes some JavaScript, has a tool server answering on her laptop. So far she has been pasting its output into her terminal session with Claude by hand, and she wants Claude to call it directly.

Her program is an MCP server, which gives Claude tools it can call, and it uses the Streamable HTTP transport. Claude Code, Anthropic's command-line coding tool, can reach it because both run on her machine. She registers it with `claude mcp add --transport http <name> <url>`:

```bash
claude mcp add --transport http quickstart http://localhost:3000/mcp
```

Claude Code confirms where it saved the entry:

```text
Added HTTP MCP server quickstart with URL: http://localhost:3000/mcp to local config
```

By default the entry belongs to the current project folder. Lucía therefore runs the command from her server's folder and uses Claude Code from there afterward.